**"But everyone here uses a browser"**

Nobody on a wedding-planning startup's content team touches a command line, so the engineer setting up their self-hosted Claude Managed Agents server plans to skip the terminal login and configure only browser access.

That step can't be skipped. The server's console, its webpage for agents and sessions, signs people in through the identity provider application that was registered for the terminal login. Single sign-on therefore comes first, including the part that lets developers log in from a terminal.

Next, the engineer opens that same application in the identity provider and adds the server's HTTPS address as a second redirect URI. It must end in a trailing slash:

```
https://cma.example.com/
```

The application must also allow the origin `https://cma.example.com` for cross-origin (CORS) requests, and its audience must be the first entry of `audiences` in the issuer entry.